**Q: I'm building an MCP client and want to suggest values while someone fills in an argument. Is there a protocol message for that, and which side sends it?**

Yes. The Model Context Protocol (MCP) method is `completion/complete`, and it travels from the client to the server, asking for completion options for an argument. In schema version 2026-07-28 the request type is `CompleteRequest`, and all four of its fields are required:

```ts
interface CompleteRequest {
  jsonrpc: "2.0";
  id: RequestId;
  method: "completion/complete";
  params: CompleteRequestParams;
}
```

The `jsonrpc` and `method` values are fixed literals. The `id` is a `RequestId`, because this is a request that expects a response. Unlike the generic `JSONRPCRequest`, where `params` is optional, `CompleteRequest` always needs its `params`, typed as `CompleteRequestParams`.